**Q: My company uses Claude on a Team plan. If I opt in to letting Claude remember sensitive stuff, who's in charge of those memories afterwards, me or the account owner?**

You are. In Claude Team and Enterprise organizations, a member who has opted in to sensitive topics in memory (subjects like health, politics or religious beliefs) controls their own sensitive memories. You can view individual entries, delete them, or turn sensitive topics off so that Claude stops saving new ones.

Owners can't view or edit a user's individual memories. Their controls cover whether memory is available and whether sensitive topics are allowed for the organization. One related point: memory entries are included in standard conversation history exports.